mAI Pilot is the platform of Humach, a customer experience (CX) solutions provider, and its AI functions are powered by Claude in Amazon Bedrock. The Claude case study on Humach lists five of them: Digital Voice Agent, Live Agent Assistance, Custom Language Models (CLMs), Sentiment Analysis and Content Classification. Together they let Humach offer an integrated CX platform without relying on multiple vendors or technologies, according to the case study.